The matter-close skill in the litigation-legal plugin of Anthropic's claude-for-legal repository appends a final entry to the matter's `history.md` file using this template, where `matter.md` is the matter's intake file:

```markdown
## [YYYY-MM-DD] — Matter closed: [resolution-type]

**Resolution:** [narrative — what happened, on what terms]
**Final cost:** [amount + structural terms if any]
**vs. initial exposure:** [compare to matter.md intake range]
**Reserve accuracy:** [if applicable]

**Lessons:**
[2-3 sentences — honest retrospective]

**Related doc:** [settlement agreement / final order / etc., if provided]
```

Reserve accuracy is filled in only if applicable, and the related document only if one was provided.